**Q: What does "scheduled deployment" mean when the Claude Managed Agents server is one we host ourselves? Does the agent carry on in one long session?**

A scheduled deployment runs an agent at set times, so recurring work happens without anyone starting it. There is no single long session: your self-hosted Claude Managed Agents server starts a new session for each run.

The feature fits work that repeats, such as a nightly report, and it lets agents run on a schedule without your team maintaining a scheduler of its own.

Check your authorization setup before planning around it. Scheduled deployments aren't available on a server where your own authorization service replaces the built-in roles.